**Before I combine async tools with message threads: any known trap?**

There is one. Message threads on the Claude API (beta, header `message-threads-2026-08-12`) support async tools only in some cases. The risk is in continue requests, the ones that send only new messages with `"thread": {"type": "continue", "previous_message_id": "<previous id>"}`.

Such a request can return a 404 error if it sends a `tool_result` block with `status: "running"`. It can also return a 404 if it sends a later block for a call that was reported that way. Not every such request fails, but your client should be ready for it. Keep the full conversation on your side, because the recovery for a 404 `thread_not_found` is to send it in a new create request.